Months after someone paused the integration on GitHub, a fitness-tracker company wants Claude in Slack working in its `pulsefit` organization again. The app still shows among the organization's installations, so the developer assumes all is ready.

For a Claude Tag Bundle, the setup attached to Slack channels or workspaces, a suspended installation doesn't count as a connected GitHub organization, and neither does a personal account. On github.com two things must be true: Claude's GitHub App is installed in the organization, and the organization is connected in claude.ai. On a GitHub Enterprise host that's set up in claude.ai, the organization needs that host's GitHub App installed.

The developer should also check which repositories the installation covers, because those are the ones the GitHub App reaches on either host. The Claude Tag API is a beta available to Claude Enterprise organizations only.